**Q: New to the Claude API in Python here. The "Building with the Claude API" course keeps calling `add_user_message` and `add_assistant_message`. Are those built into the SDK?**

They are small helper functions that the Claude Academy course defines itself. Each one takes a `messages` list and a piece of text, builds a message dict, and appends it to the list:

```python
def add_user_message(messages, text):
    user_message = {"role": "user", "content": text}
    messages.append(user_message)

def add_assistant_message(messages, text):
    assistant_message = {"role": "assistant", "content": text}
    messages.append(assistant_message)
```

The only difference between them is the `role`, which is `"user"` in the first and `"assistant"` in the second. You start with an empty list, call the helpers to build up the conversation, and send that list as the `messages` parameter of the request.